# Architecture decision record: per-tool field for unbuffered tool input

**Context.** Our document-drafting service shows tool input live by using fine-grained tool streaming, which delivers a tool's input as Claude generates it, with no server-side buffering or JSON validation. The service runs on Claude 4-series models and switches the feature on with the `fine-grained-tool-streaming-2025-05-14` beta header. The roadmap adds a computer use toolset entry to the same requests.

**Decision.** Remove the header from every request. Set `eager_input_streaming` to `true` on each user-defined tool whose input we display live, and keep streaming enabled on the request.

**Reasons.**

- The per-tool field replaces the beta header.
- The header cannot share a request with a computer use or browser use toolset entry. The API rejects any request that sends both, which would block the roadmap item.
- The feature's status is stable on each of its supported platforms: Amazon Bedrock, Amazon Bedrock (bedrock-runtime), Claude Platform on AWS, Claude Models on Google Cloud (Anthropic managed), Claude Models on Google Cloud (Google managed), Microsoft Foundry and the Claude API.

**Model constraint.** Within the 4-series, the service must select from the six models that support the feature:

- Opus: `claude-opus-4-8`, `claude-opus-4-7`, `claude-opus-4-6`, `claude-opus-4-5-20251101`
- Sonnet: `claude-sonnet-4-6`
- Haiku: `claude-haiku-4-5-20251001`

**Consequences.** The header turned fine-grained streaming on for every tool that left the field unset. Once it is gone, those tools return to standard buffered streaming, where the API buffers and validates each parameter value before sending it. We must therefore flag the live-preview tools in the same change. Flagged tools can still produce partial or invalid JSON, so the guarded parser stays in place.